**Q: URL-based MCP allowlist plus claude.ai connectors in self-hosted Claude Code. Which URLs do I add?**

Add `allowedMcpServers` entries that match the three Anthropic proxy paths for delivered connectors:

```text
https://api.anthropic.com/v2/ccr-sessions/*
https://api.anthropic.com/v1/code/sessions/*
https://api.anthropic.com/v1/code/mcp/*
```

These entries are needed because Claude Code applies the `allowedMcpServers` policy setting to the connectors Anthropic delivers, such as GitHub, Slack, and Linear, as well as to servers seeded from the runner host and servers users add. Without them, an allowlist deployed for other servers blocks the connectors. Allowed connectors are still called from Anthropic's infrastructure, so their traffic goes through `api.anthropic.com`. This applies to Claude Code self-hosted environments, which are in public beta on Team and Enterprise plans.